Tracing a number or figure back to its origin in Claude Science begins with asking Claude how it was made. For a comparison of Claude's claims and figures with the underlying code and output, the tool to use once code has run is the Reviewer, located in the chat's activity panel. Neither step replaces personal verification: mistakes by Claude are possible, and users should check a result themselves before relying on it.